**Q: Bucket's tested. What's the sequence to actually enable Enterprise Frontier Safeguards on Claude Models on Google Cloud (Anthropic managed)?**

Start with a new workspace on the Claude Console's Workspaces page, even if you have others. The Default Workspace can't use Enterprise Frontier Safeguards (EFS, in beta). Select the **Enterprise Frontier Safeguards** card, choose your bucket under both **Sealed Safety Data storage** and **Safety Case and Transcript storage**, add your key if you use one, and save once.

When the card is selectable during creation, do everything there. Otherwise, create the workspace, open the Data retention page, switch from **Organization** to that workspace, and make the selections there. Organizations with Legacy Zero Data Retention shouldn't take that second route. Hold all requests to the workspace until you begin checking your setup.